**Does attaching a key change any other workspace setting?**

*Before I attach our KMS key to a workspace on Claude Platform on AWS: does it flip anything else on, or is it purely encryption?*

One other thing changes. Attaching a customer-managed encryption key (CMEK) to a workspace on Claude Platform on AWS enables Access Transparency for that workspace, if it wasn't enabled already. There is no way to switch Access Transparency off again. It also figures in the prerequisites: Anthropic needs to have approved your organization for Access Transparency, and the Compliance API needs to be on. Without those, Anthropic can refuse to attach the key.